**Testing a latency budget instead of latency pressure**

To see a budget on the agents' clock line during the smoke test, you replace one call. The Claude Cookbook's Python notebook "Multi-agent teams under latency pressure and budgets" (September 18, 2026) tests the pressure arm by default, where every agent gets a clock plus one sentence about time, using `await run_team(QUESTION, latency_pressure=True)`. The budget arm gives agents a second number on the clock line and no extra prompt text. The two arms are separate and cannot be combined in one run. Its test call uses the `latency_budget_seconds` parameter:

```python
result = await run_team(QUESTION, latency_budget_seconds=60)
```